**"Too many commits to tell who wrote it"**

**Too many commits to tell who wrote it** is the title that the **Claude Approvals** check shows on a pull request with more than 250 commits. It applies under an enforced policy where a set excludes authors with `"!pr/authors"`, as here:

```yaml
seats: [{ count: 1, from: [humans, "!pr/authors"] }]
```

GitHub lists the check as **Action required**. To fix it, have an author squash the pull request to 250 commits or fewer and force-push.